People lose most of their ability to edit Claude Tag by hand in claude.ai and Slack, while Terraform and scripts keep writing settings through the Claude Tag API (beta; Claude Enterprise organizations only). That is the actual effect of Claude Tag read-only mode. Its label in claude.ai, **API / Terraform read-only mode**, names the API and Terraform, but the limits fall on people.